**Q: I'm curious what Notion does with Claude Managed Agents. Is it a tool for developers, or do other people use it too?**

A: Both groups use it. According to Anthropic's September 28, 2026 post, Notion lets teams hand work to Claude inside their workspace, using Claude Managed Agents, Anthropic's suite of APIs for building and deploying agents. Engineers use the capability to ship code. Other employees use it to produce websites and presentations. Anthropic adds that dozens of tasks can run in parallel while the team works on the results together. Notion is one of three examples in that post of how teams use Managed Agents, alongside Rakuten and Asana.